**Q: What Node habits should I drop when writing cross-runtime code for Anthropic's TypeScript SDK? I'm used to reaching for `process.env` and `Buffer`.**

CLAUDE.md, the contributor guide in the anthropics/anthropic-sdk-typescript repository, names several. Read environment variables with `readEnv`, not `process.env`. Outside Node-only modules, use `src/internal/utils/base64.ts` and `uuid4()`, not `Buffer` or `require`. Don't reference `process` at module scope unless a `typeof process` (or `globalThis.process?.`) guard covers it. The guide also forbids hiding imports from bundlers, whether with `webpackIgnore` comments, variable specifiers, or `eval`.